Goran planned to write and launch a separate program just to expose two inventory functions to his agent, although both already live inside his TypeScript application.

A second program is unnecessary with `createSdkMcpServer()` from the TypeScript Agent SDK. It creates an MCP (Model Context Protocol) server instance that runs in the same process as the application and returns a `McpSdkServerConfigWithInstance`. Only `name` is required. The optional fields are `version`, `instructions`, `tools`, `alwaysLoad` and `timeout`, where `tools` is an array of definitions created with `tool()`:

```typescript
import { tool, createSdkMcpServer } from "@anthropic-ai/claude-agent-sdk";
import { z } from "zod";

const checkStock = tool(
  "check_stock",
  "Check stock for an item",
  { item: z.string() },
  async ({ item }) => ({ content: [{ type: "text", text: `Stock for: ${item}` }] })
);

const server = createSdkMcpServer({
  name: "inventory",
  version: "1.0.0",
  tools: [checkStock],
});
```

The `timeout` option requires SDK v0.3.248 or later.